**400 when creating a cloud environment on self-hosted Managed Agents**

*Same call works on hosted. Fails on our server. Why?*

Cloud environments are a feature of the hosted Claude Managed Agents service that a self-hosted server doesn't offer. Any attempt to create one on your own server returns a `400` error.

The replacement takes two steps. First create an environment of type `self_hosted`, then deploy workers for it. Workers are the processes that poll an environment for work, and a self-hosted server relies on its own. Keep at least one worker polling each environment, because a session with no worker still starts and then stalls without an error at the first call that needs one.